"Using LLMs to secure source code," Anthropic's guide of May 27, 2026, calls for an adversarial check before a security patch ships. A discovery agent is a model set to look for vulnerabilities in source code, and for this check a new one is started. It probes the patch the way an attacker would. The aim is to confirm that the patch is comprehensive before it goes out.